A marathon calendar has Claude open race organizers' pages and pull out dates and entry fees. Its maintainer always picks the most recent release of everything and assumes that the newest option has the fewest caveats.

The newest version of the web fetch tool is `web_fetch_20260318`, and it does carry a caveat. In its default configuration it is not eligible for Legacy ZDR or EFS ZDR, two zero data retention arrangements. Like every version from `web_fetch_20260209` onward, it uses dynamic filtering, where Claude runs code to filter fetched content. This Python request keeps the newest version and turns filtering off:

```python
client = anthropic.Anthropic()

response = client.messages.create(
    model="claude-opus-5-6",
    max_tokens=4096,
    messages=[{"role": "user", "content": "List the race date and fee at https://example.com/race"}],
    tools=[
        {
            "type": "web_fetch_20260318",
            "name": "web_fetch",
            "allowed_callers": ["direct"],
        }
    ],
)
```

Zero data retention restrictions apply to Covered Models.